**Symptom: the slow job finished, but Claude never received its result (async tools, Claude API)**

*What you see.* A Python agent starts a long video render through an async tool, meaning a slow tool call that is answered right away with `status: "running"`. Claude replies, the program exits, and the finished render is never reported in the conversation.

*First check: who drives the loop?* The SDK tool runner (beta) doesn't support async tools. They need a loop that you write yourself.

*Second check: the exit condition.* An ordinary manual loop continues while `stop_reason` is `tool_use` or `pause_turn`, runs tools only at `tool_use`, appends the whole `response.content` of those turns so that the `tool_use` blocks are kept, and gives each `tool_result` the matching `tool_use_id`. Such a loop quits at `end_turn`. With async tools that is too early: as long as a call is running, the loop has to outlive `end_turn` so that it can send that call's result.

*Is the late result safe with preserved thinking?* Yes. Preserved thinking involves a prefix check, which some edits to the conversation can fail. Running results and late results both pass it.

*What to avoid while fixing the loop.* Edits that can fail the check include these, and the list is not exhaustive:

- adding the wait tool entry, or editing it;
- editing a result that comes before a response with a thinking block;
- after a compaction summary, dropping or editing a call that was still running at that point, or that call's latest result before it.

What happens after a failed check depends on the model.